SKILL.md, the core file of the plugin-structure skill in the plugin-dev toolkit for Claude Code, runs to 1,619 words. It gives a directory structure overview and covers plugin manifest (plugin.json) fields, component organization patterns, `${CLAUDE_PLUGIN_ROOT}` usage, file naming conventions and the auto-discovery mechanism. The file also addresses best practices, common patterns and troubleshooting.